Observe mode in Claude Approvals normally makes the check end neutral, which GitHub counts as passing, but policy and classifier files are an exception. On a pull request that changes one of those files, the **Claude Approvals** check can wait for one person, and that person can be the author. The check fails if the change breaks a policy or classifier file. It also fails whenever the default branch's policy file can't be used, and it keeps failing until that file is fixed.